**Always using the terminal's own selection in fullscreen Claude Code**

If holding a modifier key for every selection gets tiresome, you can leave the mouse entirely to your terminal and still have the flicker-free display and stable memory of Claude Code's research-preview fullscreen rendering. The trade is that the wheel no longer scrolls Claude Code, and clicks no longer place the cursor, expand content, or open URLs. `PgUp`, `PgDn`, `Ctrl+Home`, and `Ctrl+End` continue to scroll. The environment variable for this is `CLAUDE_CODE_DISABLE_MOUSE`, set to `1`:

```bash
CLAUDE_CODE_NO_FLICKER=1 CLAUDE_CODE_DISABLE_MOUSE=1 claude
```